A data analyst is writing a script to double-check fraud scores, and a record dated exactly on the edge of a lookback period leaves him unsure whether to include it. The claims are from desk_agent, the eval in the anthropics/claude-cookbooks repository that uses a fictional Acme Insurance manual.

Step 9.9 of the manual scores fraud with the section 5.1 table and counts only indicators the claim file supports. It also fixes the date rules. Day counts are calendar days between the two dates, so June 1 to July 1 is 30 days. A window of N months ending on the date of loss runs from the same calendar day N months earlier up to the day before the date of loss. His script should therefore include that starting calendar day and exclude the date of loss itself.